**Clearing out a decommissioned EFS bucket: `media/` versions delete fine, `slab/` versions won't. Why the difference?**

A bucket policy statement explains it. Customer-held S3 buckets for Enterprise Frontier Safeguards (EFS) on Claude Platform carry this deny:

```hcl
{
  Sid       = "NobodyHardDeletesSlabVersions"
  Effect    = "Deny"
  Principal = "*"
  Action    = "s3:DeleteObjectVersion"
  Resource  = ["${local.bucket_arn}/slab/*", "${local.bucket_arn}/safeguards-data/slab/*"]
},
```

The principal is `*`, so no request can permanently delete a version in either slab folder, including yours. `media/` isn't in the resource list, so this statement leaves it alone. Remove the statement first when you want to empty the bucket. Lifecycle rules keep removing `slab/` versions even while it stands.